**Q: Clicking "Allow" for every edit is slowing me down. Can Claude in Google Sheets just go ahead?**

For ordinary content edits, yes. The sidebar of Claude for Google Workspace (beta, in Google Docs, Sheets, and Slides) has a mode selector at the bottom with two settings. "Ask before edits" is the default: Claude shows what it is about to do in plain language and waits for you to click "Allow." Switch to "Accept all edits" and Claude makes ordinary content edits without stopping. That mode does not remove every prompt. Claude still pauses for approval on anything that touches links, external images, web addresses, or someone's access to the file.